**Toggles that wait for the next user turn**

Flipping the orchestration mode off and straight back on between two turns sends no exit notice in Anthropic's Python SDK example for the Claude API, where the mode gives `claude-opus-5-6` standing consent to fan out to subagents. Likewise, disabling a mode that was never announced queues nothing. The switch is deferred: state is recorded immediately, while any notice travels as a mid-conversation system message (a feature limited to supporting models and platforms) after the following user message. The method that records this state is `set_mode()` on the `ModeAgent` class.

```python
agent = ModeAgent(MODEL)
agent.turn(task)        # mode announced
agent.set_mode(False)   # exit notice queued, nothing sent
agent.set_mode(True)    # pending exit notice canceled
```